# Troubleshooting plugin usage figures on Claude Team and Enterprise plans

These entries cover the usage figures for plugins and skills on the **Inventory** tab of **Plugins & skills**, or the **Plugins** page, in Claude's **Organization settings**.

**A plugin shows a dash under Users (30d).**
The column normally holds the number of distinct people in the organization who used the item in the last 30 days. A dash appears when there's no data for the item. Don't read it as zero, and don't conclude from it that the plugin went unused.

**Activity (30d) is much larger than Users (30d).**
The figures measure different things. On an item's page opened from the **Inventory** tab, **Activity (30d)** is the number of times the item was used in the last 30 days. **Users (30d)** counts people, and each person counts once however often they used the item.

**A member quotes usage numbers without access to Organization settings.**
This is expected. Members on Team and Enterprise plans see usage figures on a plugin's or skill's own page. The **Users (30d)** and **Activity (30d)** figures an Owner sees after opening an item from the **Inventory** tab are the same ones members see when they open that item themselves. What **Organization settings** adds is a single view across all items.

**You want Cowork activity in your own telemetry system.**
That need is covered by monitoring, which exports members' Cowork activity to your organization's OpenTelemetry collector. Monitoring is controlled separately from plugin availability, the setting that decides whether a plugin is hidden, available to install, installed for everyone, or required.